# Decision guide: keep Default or configure a Claude Code cloud environment

Claude Code cloud sessions run in cloud environments, and the one named Default is the plain starting point. It offers **Limited** network access, meaning package registries and other allowlisted domains are reachable, and it has neither environment variables nor a setup script. Sessions in it begin with the pre-installed tools and nothing more.

Default is the right choice until a task has one of three needs:

| The task requires | Setting to use |
|---|---|
| Domains outside the default allowlist | **Network access** |
| Variables set for Claude's sessions | **Environment variables** |
| Dependencies installed before Claude starts working | **Setup script** |

An environment can also store network secrets, which keep an API key outside the session.

When a need applies, there are two routes, both in the environment selector under the message box on the new-session screen at claude.ai/code.

**Add a new environment.** Select **New environment**, complete the form in the dialog, and select **Add environment**. The session being started then uses the environment just added.

**Change an existing environment.** Hover over its row, select the settings icon that appears at the right, make the changes, and finish with **Save changes**.

For a new environment or one of your own, the three settings in the table appear as rows in the dialog, and selecting a row opens that setting. Save after the last change.